**No `action` field: each desktop action is its own member**

A handler that looks for `action` inside `input` finds nothing under the computer use toolset, since the block's `name` identifies the action and `"toolset_name": "computer"` accompanies it. Seventeen names are possible. Keyboard: `type`, `key`, `hold_key`. Viewing and position: `screenshot`, `zoom`, `cursor_position`. Mouse: `left_click`, `right_click`, `middle_click`, `double_click`, `triple_click`, `left_click_drag`, `mouse_move`, `left_mouse_down`, `left_mouse_up`, `scroll`. Timing: `wait`. Only the named member's parameters appear in `input`. These members make up `computer_toolset_20260801` on the Claude API, which isn't currently available in Claude Managed Agents.